Certain leftovers are sure and others are only possible once a project in claude.ai's new projects experience has been removed. Published artifacts stay, as do files that sessions left on self-hosted runners or users' computers. Some chats, users' uploads, some scheduled tasks, some remote sessions and sessions that predate an upgrade from a classic project might stay. For that reason, a Claude Enterprise organization cannot treat success from the Compliance API's Delete project endpoint as proof of complete removal.